`password`, written entirely in lowercase, is the join password field in Zoom Meeting SDK Web Component View; `passWord` with a capital W is wrong there. The Zoom plugin's `zoom-meeting-sdk-web` skill advises two checks for join errors: signature generation, and the spelling of this field (`passWord` vs `password`).

```ts
await client.join({
  signature,
  sdkKey,
  meetingNumber,
  userName,
  password,
});
```